**Q: We've got a service sending fast mode requests to Opus 4.6, and it works nicely. I figured the Opus 4.8 fast mode news was just an extra option and we could leave our setup alone. True?**

No, those requests need to move. Anthropic's changelog entry of May 28, 2026 said that fast mode for Claude Opus 4.6 was deprecated, and that users need to move those requests to Claude Opus 4.8 or Claude Opus 4.7. Either model is a named destination.

The same entry announced fast mode for Claude Opus 4.8, which runs that model at 2.5 times its normal speed. If you pick Claude Opus 4.8, note that its fast mode was then a research preview available only on the Claude API.